The Claude Tag Datadog connector can be verified with a single question to Claude. In a channel where the connector is on, start a new thread and send:

```text
@Claude what can you access from this channel?
```

Datadog appears in the list once the connector is live. New threads pick up the connector on their own, whereas in an existing thread Claude has to be asked to use the service by name.